A workflow, in applications built with the Claude API, is a predefined series of calls to Claude designed to solve a known problem or set of problems. It is the approach to use when the developer can picture the flow of steps ahead of time. In practice, that means the exact sequence needed to complete the task is already known before the application runs.